**The Code tab is just gone from my work copy of Claude Desktop. It used to be there, greyed out. Is my install broken?**

Probably not. If your company runs Claude Desktop as a third-party (3P) deployment and an administrator has disabled Code, a missing tab is the expected result. Claude Desktop v1.28929.0 (2026-08-11) changed how the app presents that state: the Code tab is hidden entirely, where earlier versions displayed it greyed out. The greyed-out tab you remember and the absent tab you have now can reflect the same administrator decision. If you need Code, ask your administrator about it.